**Migration notes: a streaming C# app moving to Microsoft Foundry**

Suppose a C# service streams responses from the Claude API and relies on client-side fallback, the beta SDK middleware that sends a refused Messages API request to the next model on a list. It uses Claude Opus 5.6 for long answers and Claude Haiku 5.5 for short ones. The team plans to move it to Microsoft Foundry.

**Step 1: Find out who hosts the deployment.** Foundry has two variants with different coverage. Foundry hosted on Anthropic has the same twelve models as the Claude API and both Google Cloud offerings (Anthropic managed and Google managed): Claude Fable 5.2, 5.1, and 5; Mythos 5.2, 5.1, and 5; Opus 5.6, 5.5, and 5; Sonnet 5.6 and 5.5; and Haiku 5.5. Foundry hosted on Azure has five: Claude Opus 5.5, Opus 5, Sonnet 5.6, Sonnet 5.5, and Haiku 5.5. Both variants are in beta on the Messages API.

**Step 2: Compare your models to that list.** Hosted on Anthropic, both models remain supported. Hosted on Azure, Opus 5.6 has no client-side fallback support, and neither does any Fable or Mythos model, so the long-answer path needs a listed model such as Opus 5.5.

**Step 3: Keep the refusal check on the Haiku path.** Haiku 5.5 is on both Foundry lists, but being listed doesn't remove its streaming limit. Its refusals carry no credit token, which is why the C# SDK never retries them in a stream. TypeScript, Java, and Ruby behave the same way. Python, Go, and PHP retry a streamed Haiku 5.5 refusal only if no output has been produced yet. The service should still inspect the stop reason once each stream ends.